The ElevenLabs <> Claude cookbook, in anthropics/claude-cookbooks, teaches developers to build a low-latency voice assistant from ElevenLabs speech processing and Claude responses, and then proposes further work. Its "Project Ideas" list, meant for developers who are already comfortable with the assistant, has six entries: Meeting Note-Taker, Language Learning Tutor, Interactive Storyteller, Hands-Free Coding Assistant, Voice-Activated Smart Home and Personal Voice Journal. They are offered as suggestions for what to build next.